**Detecting a refused request after moving to Claude Sonnet 5.6**

A request that an application's previous model answered may be refused once the Messages API code points at Claude Sonnet 5.6, because of that model's safety classifiers. The application should therefore find out whether a refusal happened first and read the content second. The check is whether the response carries this value:

```json
"stop_reason": "refusal"
```

The reason may be given as a refusal category, which also selects the retry model when default fallback has been opted into. The category can be found in `stop_details`, which Java and PHP call `stopDetails` and which C# and Go call `StopDetails`.